**Q: How do I enable Claude Tag in Slack Connect channels, and who's allowed to do it?**

An Owner of your Claude organization or a Claude Tag admin can do it. For these channels, which your Slack workspace shares with another company, go to **Claude's access > Channels** and open the page for the scope you want: the **Slack** page, a workspace's page, or one channel's page. On its **Advanced** tab, set **How should Claude work in channels with guests** to **Channel only**.

That one value also covers the scope's channels that include guests. A scope you already set to **Channel only** or **Full access** for guests therefore answers in its Slack Connect channels too. Before you turn Claude on, review each channel's bundles and memory files, which the other company could reach.